# Lecture notes: three habits, line by line (Claude API, Python SDK)

Any Claude agent with thinking enabled needs three habits in its tool loop. The code below marks where each one lives. `send()` makes a `client.messages.create(...)` call with adaptive thinking and a record-lookup tool, and `RECORDS` is a dictionary of shop data.

```python
while True:
    response = send()
    messages.append({"role": "assistant", "content": response.content})  # B, C
    if response.stop_reason != "tool_use":
        break
    results = [
        {
            "type": "tool_result",
            "tool_use_id": block.id,
            "content": RECORDS.get(str(block.input["id"]), "Not found"),
        }
        for block in response.content
        if block.type == "tool_use"  # A
    ]
    messages.append({"role": "user", "content": results})  # C
```

**A. Select blocks by type.** Position is unreliable, because a response may open with a tool call and contain no thinking block. Checking `block.type` for `"thinking"`, `"tool_use"` or `"text"` removes the need for an extra case.

**B. Return the response whole.** `response.content` goes back intact, so any thinking blocks go with it.

**C. Only add.** Every write to `messages` is an append.

One pass runs in this order: request, store the assistant content, stop unless tools were requested, then put all tool results into one user message. Each result names its call through `tool_use_id`.

**What the loop lacks.** It treats every stop reason except `tool_use` as the end of the turn, so `max_tokens` gets no handling of its own. It also has no ceiling on requests per turn. Both gaps need closing before production. Developers who prefer not to hand-write this loop can use the tool runner, which executes the same loop for them.